**Do I have to rename all my MCP servers for the upgrade?**

*Mine are `docs-search`, `billing_v2` and `localhost:8080`, used through the MCP connector. All three work on Claude Sonnet 5.5.*

Only one needs to change. Short names built from ASCII letters, digits, hyphens, and underscores need no edits on Claude Sonnet 5.6, which covers `docs-search` and `billing_v2`.

`localhost:8080` fails. It contains a colon, and Claude Sonnet 5.6 returns a 400 error for it even though Claude Sonnet 5.5 accepts it. Something like `local-8080` fits the safe pattern.

For any name outside that pattern, whether it's long or uses other characters, test it against Claude Sonnet 5.6 and rename the server if the API rejects it.